**Moving Claude Haiku 4.5 calls off Agent Platform and onto the Anthropic-run Google Cloud offering. Does the model string with the `@` carry over?**

It needs a small edit. The `@` form is what Claude Models on Google Cloud (Google managed) uses for models earlier than Claude 4.6: the Claude API ID, with `@` replacing the hyphen before the snapshot date. Claude Models on Google Cloud (Anthropic managed) uses the Claude API ID unchanged.

```
Google managed:     claude-haiku-4-5@20251001
Anthropic managed:  claude-haiku-4-5-20251001
```

Both strings name the same model, so swap the `@` back to a hyphen when you move. The difference applies only to models earlier than Claude 4.6. Claude 4.6 and later models use their Claude API IDs on both offerings.